Agent design on the Claude API covers three main decisions. The first is which primitives to reach for, meaning which of the platform's building blocks the agent will use. The second is how to design the tool surface, the set of tools that Claude can call; a typical question here is whether an action runs through a general bash tool or gets a dedicated tool of its own. The third is how to manage context and cost over long runs.